**We don't always get a standalone NDA. Sometimes the confidentiality language is just one piece of a bigger contract. What does the NDA triage skill in Anthropic's Legal plugin say about that situation?**

The triage-nda skill addresses this case directly. When an NDA is part of a larger agreement, such as a confidentiality section in an MSA (master services agreement), the skill tells Claude to note that the broader agreement context may affect the analysis. A related check appears in the skill's quick screen, under Agreement Structure, where Claude is asked to confirm that the NDA is a standalone agreement and not a confidentiality section embedded in a larger commercial agreement.